# Walkthrough: giving Claude Tag channels a database client

A data team asks Claude Tag (Claude in Slack) to query a database and finds that the session sandbox, which begins with only a standard toolset, has no client for it. A gap of this kind is filled by an environment, and an Owner sets it up across two admin pages.

**Create it.** On the **Cloud environments** page in admin settings (`claude.ai/admin-settings`), add an organization-shared environment. Fill in the setup script that installs the client, any environment variables, and the network access level.

**Decide how far it reaches.**

| Chosen on | Sessions affected |
| :- | :- |
| A channel | That channel alone |
| A workspace | Each channel in it where no environment was chosen |
| The **Slack** page | All workspaces |
| A channel rule with a pattern like `inc-*` | Channels whose names match |

A channel rule goes ahead of the setting on the workspace or **Slack** page that it's for. It doesn't replace a self-hosted environment that is limited to some members or has been deleted.

**Select it.** Go to **Claude's access > Channels** and open the page for the scope, using **Slack** for the whole organization. Here the Owner opens the data team's channel. On the **Advanced** tab, find **Sessions** and pick the new entry in **Environment**.

**Verify it.** Begin a new thread in the channel and ask Claude to run the client. Testing in the thread where the problem surfaced would show no change, since threads in progress stay on their original environment.